The FDA Product Classification Database and 21 CFR 860 are the two resources listed under "Classification" in the device resource table of the Clinical Trial Protocol skill, part of Anthropic's anthropics/healthcare repository. The skill has Claude use the database, at https://www.accessdata.fda.gov/scripts/cdrh/cfdocs/cfPCD/classification.cfm, when determining a device's class and product code. It points to the regulation, 21 CFR 860, for understanding the classification criteria.